A screenwriting partner app lets Claude's API hold each brainstorming session between turns. To save effort, the developer wants to check every response for a sign that the turn was saved, and to write recovery code later if problems show up.

No such sign exists. Message threads, a beta feature of the Claude Messages API (header `message-threads-2026-08-12`), are best-effort, and no response says whether the API stored that turn. The app finds out when a continue request returns a 404 with the error code `thread_not_found`.

That leaves the application as the source of truth. It records every message itself, both the writer's turns and Claude's replies, even though continue requests send only the new ones. It also ships with a replay path from the first version: resend the full conversation, with `system` and `tools`, in a new `"thread": {"type": "create"}` request.